**Q: No monthly recap in my Claude account. Is it paid-only, or blocked in my country?**

Neither is the cause. Claude's monthly recap, the overview of how you have been using Claude, is available on Free, Pro, Max, and Ultra plans, and in all regions where Claude is offered. You can see it on the web, in Claude Desktop, and in Claude for iOS and Android.

Three things can explain why yours is missing. First, Team and Enterprise plans don't have it. Second, the recap only appears when memory is turned on, so check that setting. Third, the feature is rolling out gradually, which means it may not have reached you yet. If your plan qualifies and memory is on, check back later.